**`forceRemoveDeletedPlugins` in a Claude Code marketplace**

`forceRemoveDeletedPlugins` is a top-level key in `marketplace.json`, the catalog file of a Claude Code plugin marketplace. Setting it to `true` makes Claude Code uninstall a plugin from users' machines after the operator removes it from the catalog, rather than leaving a copy behind.

```json
{
  "name": "your-marketplace",
  "owner": { "name": "Your Org" },
  "forceRemoveDeletedPlugins": true,
  "plugins": [
    { "name": "code-formatter", "source": "./plugins/code-formatter" }
  ]
}
```

One exception applies on Claude Code v2.1.348 or later: removed plugins stay installed for users whose `github` or `git` marketplace source has a `path` field other than `.claude-plugin/marketplace.json`.